**What have investment firms said about using Claude in Excel with Opus 4.6?**

Anthropic quoted two on February 5, 2026. Lloyd Hilton, Head of Hg Catalyst, said "Claude in Excel powered by Claude Opus 4.6 represents a significant leap forward." Hilton described its use from due diligence to financial modeling, taking unstructured data and working with minimal prompting to automate complex analysis.

Ben Letalik, Sr. Director, Digital Transformation & Innovation at BCI, which Letalik described as one of Canada's largest institutional investors, praised Claude Opus 4.6's "enhanced speed, precision, and capacity for complex tasks, like multi-tab analysis in Claude in Excel."